After pasting Claude's GitLab personal access token and clicking **Connect**, an admin may want proof that the token was saved and a view of the places it covers. Claude Tag shows both in its admin settings. Go to **Organization settings > Claude Tag** and look for GitLab on the **Claude's connectors** tab under **Claude's access**. On GitLab's page, the token should be listed in the table named **Access from**, with the places where it applies shown under **Used at**.